**Mid-session changes to `allowed_domains` and `blocked_domains`**

`allowed_domains` and `blocked_domains` are domain filters, a kind of per-tool web setting in Claude Managed Agents (beta). When they are updated on an existing session, the new values apply to the rest of that session. The change is made through the session's `agent.tools` and does not alter the underlying agent. Java and PHP name the fields `allowedDomains` and `blockedDomains`, while C# and Go name them `AllowedDomains` and `BlockedDomains`.